**Q: I read a Medium rating from vendor-agreement-review as "don't bother raising it." Is that what it means?**

That description fits Low better than Medium. In the `vendor-agreement-review` skill of Anthropic's commercial-legal plugin, 🟡 Medium means you push in the first round and accept the term if it is the last open item. It covers a term inside the playbook's fallback range but short of the team's standard position. 🟢 Low means "Note it, don't spend capital," and covers a term the playbook explicitly tolerates or a purely stylistic deviation. A Medium item should therefore go to the vendor in the first round, while a Low item is only recorded.